**Q: When people ask an AI assistant about my field, I suspect other sites get the credit. Can Atlan's AEO plugin show me whether I'm cited, and who is cited if I'm not?**

Yes, that is the job of `ai-citation-tracker`, one of six skills in Atlan's Claude marketplace plugin "AEO Skills: AI Visibility Audit and Reports" (AEO is answer engine optimization). The skill tracks whether ChatGPT, Claude, Perplexity, Gemini and AI Overviews cite your site or name your brand, and it also tracks who they cite instead. The plugin's listing gives "are my pages cited in AI search" as an example of a request that the skill is meant for.